Artifacts, such as the interactive apps that Claude builds in a conversation, can call Claude directly. They are not limited to displaying static content. An app built as an artifact can therefore analyze what its user has saved, generate personalized suggestions, write custom text, or respond to what the user is doing. A bucket list artifact, for instance, can send its saved experiences to Claude and receive a fresh recommendation.